**Skill `name` uniqueness in self-hosted Claude Managed Agents 0.20.0**

A skill's `name` must be unique across an agent and its subagents in self-hosted Claude Managed Agents 0.20.0. If two different skills in that group share a `name`, you can't create a session. Remove one of the skills or rename it. This is among the requests that work in 0.18.0 and fail in 0.20.0, so deal with duplicates before the upgrade's maintenance window.